Claude Code shows no regex-driven link badges in its footer until you define rules for them. A rule is an object made of a `pattern` regex, a `url` template, a `type` of `"regex"`, and optionally a `label`. Named capture groups carry matched text into the link: a group called `key` fills `{key}` in both `url` and `label`. The rules form an array under `footerLinksRegexes`, placed in user settings (`~/.claude/settings.json`) or managed settings.

```json
{"footerLinksRegexes": [{"type": "regex", "pattern": "\\b(?<key>PROJ-\\d+)\\b", "url": "https://issues.example.com/browse/{key}", "label": "{key}"}]}
```